# How to Add Claude to a Slack Channel and Confirm It Works

Claude Tag, which is Claude working in a Slack workspace, operates only in channels that Claude has been added to. These steps add it to one and verify the result.

**1. Invite Claude.** In the channel's message box, run:

```text
/invite @Claude
```

Slack rejects `/invite` when it is sent from inside a thread, so use the channel's own message box. Alternatively, mention `@Claude` in a message, and Slack prompts you to add it.

**2. Handle a permission refusal, if one appears.** The message "You don't have permission to invite people to this channel" means that the channel or workspace limits who can add people. Open **Channel details** → **Agents & apps** (some Slack versions call it **Integrations**), select **Add**, and pick **Claude**. You can also ask someone who can add people to the channel to add Claude for you.

**3. Look for the intro.** The first time a person invites Claude to a channel, Claude posts a short intro on its own. It reads the channel's history and suggests a few tasks it could pick up. No intro posts when a bot adds Claude, in org-shared channels, or in channels that already have memory, so its absence in those cases is expected.

**4. Run a check.** Send this in the channel:

```text
@Claude what can you access from this channel?
```

Any reply shows that Claude is running there, and the content of the answer tells you what it can reach.